**Calling Update Plugin without a beta header**

A request that sets a Plugin's served version through the Plugins API for Claude Enterprise organizations can go without any beta header, as long as it sends `anthropic-version`. A value such as `anthropic-version: 2026-10-21` meets that requirement on `POST /v1/organizations/plugins/{plugin_id}` (Update Plugin). The optional header that the endpoint still accepts is `anthropic-beta: ce-plugins-2026-09-01`.